**Putting a ceiling on automatic continuation**

Amara runs a tutoring app and wants cut-off explanations to continue without her code asking. She worries that one rambling answer could keep continuing with no end.

In the Anthropic TypeScript SDK, the beta `betaAutoResumeMiddleware` resumes turns that stop early, and it works within limits that she sets. She passes `maxResumes`, `shouldResume` or both:

```ts
import Anthropic, { betaAutoResumeMiddleware } from '@anthropic-ai/sdk';

const client = new Anthropic({ middleware: [betaAutoResumeMiddleware({ maxResumes: 3 })] });
```

At a limit, she gets the turn as it is, so her app should expect that an answer may still be unfinished.

The limits also reach two other helpers. A message thread, the beta server-side conversation created with `client.beta.messages.thread(...)`, resumes its turns within the same limits. A tool runner, the loop that executes tools for the model, stops at a turn that reaches them.